A thread in a Claude Managed Agents (beta) multiagent session is the context-isolated event stream in which one agent runs. All threads share the container's filesystem, but each keeps its own conversation history and its own tools. A subagent therefore has not seen what the coordinator, the agent that delegates, has read or discussed. Anything the subagent must act on has to be stated in the delegated message or written to disk, where the subagent can read it.